The separate check on Claude's own actions in Claude in Chrome is something Anthropic added after the browser extension's pilot. Under the "automatically approve" setting, it reviews consequential actions against the user's original request and blocks those that don't match. Anthropic says that the check "creates fewer interruptions while maintaining oversight."